To display correct recording controls, a React app on the Zoom Video SDK for Web has to track the current recording status, whether recording can start, and whether a consent dialog is open. One approach defaults these to `RecordingStatus.Stopped`, `false` and `false` (as `status`, `canRecord` and `showConsent`), then reads the first two from the recording client in an effect. The Zoom plugin's example component `RecordingControls`, in anthropics/knowledge-work-plugins, works this way:

```typescript
const recordingClient = client.getRecordingClient();

useEffect(() => {
  // Initial state
  setStatus(recordingClient.getCloudRecordingStatus());
  setCanRecord(recordingClient.canStartRecording());
  // ...
}, [client, recordingClient]);
```